**`slack_channel` and `slack_workspace` as `type` values**

`slack_channel` and `slack_workspace` are the `type` values of the two Slack objects in the Claude Tag API, a beta for Claude Enterprise organizations. On a `slack_channel`, the `slack` field holds Slack's own `workspace_id` and `channel_id`. On a `slack_workspace`, it holds `workspace_id` only. The objects otherwise have the same fields: their IDs, their settings and the source of each, and when they were set up and last changed.